**What you give up by dropping reply records**

A self-hosted Claude Managed Agents server that has no records of model replies can't link a reply to its session. If you accept that loss, the server can stop making the records and permanently delete the existing ones from your database, which usually happens within 2 hours of the last restart. Copies in backups aren't touched. Bring all servers to the latest release before changing anything, because earlier releases won't start with this configuration. Then set `store.model_request_retention_days` to `0` and restart them.